The doubled `.Error.Error` in C# batch-handling code is not a typo. For an errored result from the Claude Message Batches API, the Anthropic C# SDK nests the error type two `.Error` levels below the picked result. Once `item.Result.TryPickErrored(out var failed)` has matched, the type is reached through both levels and read with `.Raw()`, giving the expression `failed.Error.Error.Type.Raw()`.

```csharp
Console.WriteLine($"{item.CustomID}: {failed.Error.Error.Type.Raw()}");
```